**Code review: porting a fast mode call to Claude in Microsoft Foundry**

A pull request moved a Python service from the Claude API to Microsoft Foundry. The service uses fast mode, the setting that raises a Claude model's output tokens per second. The author kept the request arguments that had worked against the Claude API:

```python
response = client.messages.create(
    model="claude-opus-5-5",
    max_tokens=4096,
    speed="fast",
    messages=[{"role": "user", "content": "Summarize this changelog"}],
)
```

**Comment 1: this fails on Foundry.** On the Claude API, `speed="fast"` alongside `model` and `max_tokens` is the right way to opt in with the Python SDK. Microsoft Foundry is also a supported fast mode platform, but the deployment determines the speed there. A deployment answers with an error when it receives a `speed` value it does not support, even when the underlying model can run at that speed. A `claude-opus-5-5` deployment therefore rejects `"fast"`.

**Comment 2: target a deployment of the fast model.** Foundry gives fast mode separate model IDs with a `-fast` suffix:

| Model | Fast mode model ID on Foundry |
| --- | --- |
| Claude Fable 5.2 | `claude-fable-5-2-fast` |
| Claude Mythos 5.2 | `claude-mythos-5-2-fast` |
| Claude Opus 5.5 | `claude-opus-5-5-fast` |

**Requested change:** send this traffic to a deployment of `claude-opus-5-5-fast` and remove the `speed` argument altogether. The response handling can stay: iterate over `response.content` and read `block.text` where `block.type == "text"`.